**A contractor's laptop picks up another company's configuration**

A consulting agency manages Claude Desktop on its laptops with a device profile. One consultant, who also has an account with a client, signs in with it, and the laptop ends up on the client's setup.

On Claude Desktop 2.37337.0 or later, a user who belongs to any organization that uses the Enterprise Admin Console can move a device to that organization's configuration by signing in. The organization doesn't have to be the one that manages the device.

The agency's administrator can set one of two keys in the device's managed profile. `deploymentMode` prevents the move and makes the app ignore the admin console; versions before 4.16336.0 also need `disableDeploymentModeChooser`. `forceLoginOrgUUID` allows the move only for the agency's own organization. On a device that uses the admin console, adding either to a profile with only app-behavior keys changes which settings apply.